A non-promptable offering adds a preliminary task when a platform's customers apply directly to Anthropic for Enterprise Frontier Safeguards (EFS) on Claude Platform. The platform first checks which customers it can serve with EFS. Only after that check does it send any links, such as the "Apply from a vendor's link" instructions or an enrollment link for a customer's user profile.